**`archive` source in an HTTPS-hosted marketplace (Claude Desktop on 3P)**

An `archive` source lists a zipped plugin in `marketplace.json` for a plugin marketplace served over HTTPS. It gives the zip's `url` and its `sha256`, a 64-character hex SHA-256 digest. Inside the zip, the plugin and its `.claude-plugin/plugin.json` must be at the root.

```json
{
  "name": "expense-policy",
  "description": "Answers questions about Acme travel and expense policy",
  "source": {
    "source": "archive",
    "url": "https://plugins.acme.example.com/claude/expense-policy-1.3.0.zip",
    "sha256": "<SHA-256 of the zip>"
  }
}
```